**Plan Mode's questions and output (Claude Code)**

Plan Mode in Claude Code, which analyzes your codebase without editing source files, is interactive. Claude asks clarifying questions along the way as it researches your request. It then returns a detailed plan, and that plan is one Claude can execute. Turn the mode on by pressing Shift + Tab until the status bar shows "plan mode on".